**`ant` 1.43.0 and 1.39.0: two version marks**

`ant` 1.43.0 or later is the version range to use when the `ant` CLI calls Claude Models on Google Cloud (Anthropic managed), and installing the latest release is the advice. The `ant apply` command has a version requirement of its own. The other number to know is 1.39.0. Any `ant` older than that disregards the Google Cloud settings, such as `ANTHROPIC_GOOGLE_CLOUD_PROJECT`, and its requests may go to the Claude API rather than through the Google Cloud project.